**Save and restart: the last step of adding an MCP server**

Restarting the app is the final action when connecting a Model Context Protocol (MCP) server to Claude for Desktop, and it comes right after saving the edited configuration. A developer who has just written an entry for a new server, for instance one named "weather", does both in that order. The file being saved is Claude for Desktop's `claude_desktop_config.json`.